# Briefing: the size of the Zoom Video SDK delegate and its caveats

**Subject.** The Zoom plugin in anthropics/knowledge-work-plugins documents `IZoomVideoSDKDelegate`, the callback interface of the Windows Video SDK. Its reference says the interface has 80+ methods and that none may be skipped, although an empty implementation is acceptable. It attributes significant growth to SDK v2.4.x, with additions for subsessions (breakout rooms), broadcast streaming, whiteboard, RTMS (Real-Time Media Streams) and enhanced annotation support.

**Whiteboard, annotation and subsessions.** The whiteboard pair is `onUserWhiteboardShareStatusChanged` and `onWhiteboardExported(ZoomVideoSDKExportFormat format, unsigned char* data, long length)`. Annotation has `onAnnotationHelperCleanUp`, `onAnnotationPrivilegeChange`, `onAnnotationHelperActived` and `onAnnotationToolTypeChanged`. Subsession callbacks include `onSubSessionStatusChanged` and `onSubSessionManagerHandle`.

**Live streams.** Five incoming live stream callbacks begin with `bool bSuccess`. Four of them also pass `const zchar_t* strStreamKeyID`: `onBindIncomingLiveStreamResponse`, `onUnbindIncomingLiveStreamResponse`, `onStartIncomingLiveStreamResponse` and `onStopIncomingLiveStreamResponse`. The fifth, `onIncomingLiveStreamStatusResponse`, passes a list of `IncomingLiveStreamStatus`. Live stream status changes have a separate callback, `onLiveStreamStatusChanged`.

**Two marked exceptions.**

- `onUnsharingWindowsChanged` is in the Windows template but is macOS only. It is grouped with `onShareSettingChanged` and with `onSharingActiveMonitorChanged`, which fires when the active monitors displaying a share change.
- `onShareNetworkStatusChanged` is deprecated. The other network callbacks are `onUserVideoNetworkStatusChanged`, `onUserNetworkStatusChanged` (for a specific `ZoomVideoSDKDataType`), `onUserOverallNetworkStatusChanged`, `onProxyDetectComplete`, `onProxySettingNotification` and `onSSLCertVerifiedFailNotification`.